**`config.networking` in Claude Managed Agents**

`config.networking` controls outbound access from the sandbox of a Claude Managed Agents environment. The default, `unrestricted`, gives full outbound access minus a safety blocklist. The alternative, `limited`, is recommended for production as least privilege. It permits only the hosts in `allowed_hosts`, written as bare hostnames or `*.wildcard` patterns with no scheme, plus two booleans, `allow_mcp_servers` and `allow_package_managers`, which both default to false. The setting has no effect on the `web_search` and `web_fetch` tools. Those run on Anthropic's servers rather than in the sandbox and are restricted with per-tool `allowed_domains` or `blocked_domains`.